With Claude Platform on AWS, multilingual support reaches every Claude model by two routes, the Messages API and Managed Agents, and both show the status Available. The feature covers reading and writing in languages such as French, Korean and Swahili. This platform should not be confused with Amazon Bedrock or Amazon Bedrock (bedrock-runtime), which list the Messages API alone for multilingual support.